**When an AI-drafted disclosure describes checks you must confirm**

Suppose Claude or another AI tool drafts a disclosure for your report, and the draft says you "cross-referenced with primary sources" or "verified all citations." Before using that wording, confirm that it matches what you really did, because a description of your process is a factual claim like any other in the report. People easily skip this check. It is the final step in writing an AI diligence statement with AI, the statement being your open acknowledgment of AI's role together with your commitment to stand behind the output.